**Q: I have the URL of a hosted MCP server. I started `claude` and was about to type the add command into the chat. Is that right?**

Run it in your terminal instead, outside the `claude` session. You configure the server before you begin the conversation.

For a Model Context Protocol (MCP) server that lives at a URL, the Claude Code command has this shape:

```bash
claude mcp add --transport http claude-code-docs https://code.claude.com/docs/mcp
```

`claude mcp add` registers a server with Claude Code. The `--transport http` flag says the server is hosted at a URL and isn't run as a local process. Next comes the name you choose, here `claude-code-docs`, and last is the address where the server is hosted. This example connects the Claude Code documentation server.